Two odd things turned up in the spending digest that Wen emails to department heads at a seed-research institute. The script crashed while lowercasing an empty product name, and once patched, it listed mid-month costs that she normally saw only after month end.

Both trace to December 22, 2026, when Claude Enterprise cost and usage reports changed in the Usage and Cost Analytics API and the Claude Enterprise Analytics API. First, `model`, `product` and `context_window` could now be `null` for data from November 1, 2026 (UTC). Integrations should accept those values, so Wen's script needs to handle `null` in all three fields, not just the one that crashed it. Second, some costs began to appear during the month instead of after it closes. These are not new charges, and her digest should not present them as extra spending.